The setup token rules for adding a forward proxy's certificate authority (CA) to MCP tunnel images in Claude Enterprise still apply after the token is revoked. If the setup component created the CA of a running install, pick the images as though you use a setup token: `tunnel-gateway` when the tunnel client is exempt from TLS inspection, and both `tunnel-gateway` and `tunnel-client` when all connections are inspected. The reason is that a later setup run can fail without the forward proxy's CA.